After rolling out work-account logins for the LLM gateway, Oluwaseun gets two help desk tickets. One developer's terminal sessions never use the new login, and an analyst says Claude Desktop doesn't use it either.

Both are expected limits of `inferenceIdpOidc`, the managed setting in Claude Code v2.1.347 or later for company-account sign-in to an LLM gateway.

The developer turns out to have `CLAUDE_CODE_USE_BEDROCK` set. When a cloud provider is selected through a variable such as that one, Claude Code ignores `inferenceIdpOidc`, so the company sign-in doesn't apply while that selection is in place.

The analyst's case has a different cause. Claude Desktop ignores Claude Code's `inferenceIdpOidc` key and reads a key of the same name from its own configuration. To cover the analyst, Oluwaseun has to set the key in Claude Desktop's configuration as well.